Chart 3, the third major version of the Helm chart for MCP tunnels in Claude Enterprise, carries a warning at the point where a Helm upgrade is prepared: it is never deployed on top of a chart 2 install from the research preview. The operator compares the install named in the commands against the earlier versions of the tunnel first. That comparison matters most with Argo CD or with `helm template` output that is applied to the cluster, since neither blocks chart 3 from taking the older install's place.